**Cyber Verification Program (CVP)**

The Cyber Verification Program, abbreviated CVP, appears in Anthropic's Claude changelog with an update about applications. The program is accepting constrained product applications for Defense Access. One condition is stated alongside the announcement, in these words: "Data retention is required." Applications of this kind to the CVP therefore come with data retention as a requirement.